To tell a self-hosted Claude Managed Agents server which OAuth authorization server protects which MCP servers, an operator supplies URL prefixes. Matching works on whole path segments and requires an identical scheme, host and port, while leaving the path off takes in all paths. These prefixes go in the `urls` field of an `agent_identity.wag.authorization_servers` entry. The authorization server itself is identified by the issuer URL from its metadata, copied exactly into the `issuer` field. Neither field has a default, and both must be present.